Visual context sharing in Claude in Chrome lets you give Claude visual information directly, in either of two ways: by uploading images or by capturing screenshots of specific screen regions. You can point Claude to the exact button, field, or detail you mean, which is much faster than describing a complex layout in words. Claude in Chrome is the Google Chrome extension available on paid Claude plans.